**Q: The Compliance API still lists our local sessions, so I take it our Claude Enterprise key is healthy?**

A successful listing doesn't prove that. For local sessions, meaning sessions on users' machines, the Compliance API keeps listing session metadata even when your customer-managed encryption key (CMEK) can't be used.

The transcripts are what your key encrypts. If the key is unusable, the messages endpoint returns 503 Service Unavailable instead of transcript content. So a job that only enumerates sessions can look normal during a key problem, while a job that fetches messages fails. When you see sessions listed and 503 responses on their messages, check whether your key can be used.